A VPC Service Controls perimeter can refuse Claude's requests when it contains a project that a Claude Tag Google Cloud identity connection uses. Three kinds of request are involved: exchanging Claude's token, acting as the service account if the connection names one, and calling a Google API. Check each one separately. If the request's project is inside a perimeter that restricts the API in question, add an ingress rule to that perimeter.